**Q: Which Claude Enterprise audit log events tell me that a project changed, or that someone removed a doc from its knowledge base?**

Four events apply to the `chat_project` entity: `project_created`, `project_renamed`, `project_deleted` and `project_visibility_changed`. The last includes `updated_privacy` in its event info, giving the project's new privacy or visibility.

Knowledge base changes are logged against the `chat_project_document` entity. `project_document_created` means a document was added and `project_document_deleted` means one was removed; that entity's `project_uuid` metadata points to the related project.

Expect identifiers, since project titles and content aren't exportable in audit logs. Exports also omit the new version of projects (beta), which the Compliance API activity feed records under the same events as classic projects.